# Decision guide: who turns on Claude Science for you?

Claude Science is a set of plugins and interactive viewers for data analysis and literature search in Claude chats. The way you get it depends on your plan and on what your organization has done so far.

| Your situation | What to do |
|---|---|
| Pro, Max, or Ultra plan | Add the plugins at claude.ai/science, on a computer. The same page, again on a computer, is where you manage them later. |
| Owner on a Team or Enterprise plan | Turn on Claude Science in **Organization settings > Claude Science** (claude.ai/admin-settings/claude-science). This step comes first for the organization. |
| Team or Enterprise member, Claude Science is on, an Owner installed the plugins for you | You don't need to add them yourself. |
| Team or Enterprise member, Claude Science is on, no plugins installed for you | Add them at claude.ai/science. |
| Member of an organization that hasn't set up Claude Science but allows requests for it | Select **Request access** at claude.ai/science to ask an Owner. |

On a Team plan there is a second route for that last case, since Claude may offer **Request access** in a chat on your computer. Owners see the requests in **Organization settings** on the **Requests** tab, which sits under **Notifications** or **Home**.

When you add the plugins yourself, setup has two entry points. One is turning on Claude Science at claude.ai/science. The other is a chat in which Claude may offer setup, either because the question suits Claude Science or because you asked. Someone who previously chose **Not now** sets it up from claude.ai/science.